Marisol leads a platform team at a logistics company. Her team already keeps its servers and networks in version-controlled files, and she wants the company's Anthropic setup described the same way instead of built by hand.

The Anthropic Terraform provider, kept in the GitHub repository anthropics/terraform-provider-anthropic, does this. It manages two groups of things as code. The first is resources in an Anthropic organization, such as workspaces and service accounts. The second is Claude Managed Agents resources, such as agents, environments, and vaults.

Marisol can therefore declare a workspace and the agents her developers run in Terraform configuration. The Terraform Registry has a reference page for every resource and data source that the provider offers, and the Claude Platform docs have a guided setup. The provider is in public beta, so she should expect possible breaking changes.